The entity-compliance skill in Anthropic's corporate-legal plugin treats Delaware LLCs and Delaware LPs in parallel. It says neither is required to file an annual report, while each owes a flat $300 annual tax due June 1. For LLCs it cites 6 Del. C. § 18-1107(d), tagged "[verify current fee and date]". For LPs it cites 6 Del. C. § 17-1109, tagged "[verify current]".